The bash tool's trade-off in a Claude API agent is breadth against visibility. On the positive side, Claude gains broad programmatic leverage and can carry out almost any action with shell commands. On the negative side, the harness, the developer's code that handles tool calls, receives just an opaque command string. It has no hook specific to the action, so it has nothing typed to intercept, gate, render or audit.